**`anthropic-version` and `anthropic-beta` on List Telemetry Destinations**

`anthropic-version` and `anthropic-beta` are the two optional request headers defined for List Telemetry Destinations, the beta Claude API endpoint at `GET /v1/organizations/telemetry_destinations`. The `anthropic-version` header takes a string, such as `2026-10-21` in the curl examples for this endpoint. The `anthropic-beta` header takes an array of AnthropicBeta values. Both headers are marked optional for this call.